**Old tool output that never gets cleared**

A warehouse-operations assistant uses the Claude Messages API for day-long sessions. To stop the prompt from growing, its developer turned on context editing with `clear_tool_uses_20250919`, which clears older tool results. Quick stock lookups disappear as expected, yet bulky reports from inventory reconciliation jobs stay in the prompt long after those jobs finish.

The reconciliation jobs run as async tools, and that explains the difference. Context editing is supported together with async tools, but `clear_tool_uses_20250919` skips async calls. Every async call remains in place along with all of its results, and this continues to hold after the call has ended. The developer should therefore plan the session's size on the assumption that the reconciliation output stays. The retained results can also affect the prompt cache, since they can hold the prompt above the clearing trigger.